**Q: The Elastic plugin for Claude ships just one MCP server, right?**

No, the Elastic plugin for Claude includes two MCP servers, and each one connects to a different host:

| MCP server | Connects to |
|---|---|
| Elastic | mcp.elastic.co |
| Elastic Docs | www.elastic.co |

The first server carries the same name as the plugin itself, "Elastic", and its host is mcp.elastic.co. The second is called "Elastic Docs", and it connects to www.elastic.co. Both appear under "What's included" on the plugin's listing in the Claude marketplace on claude.com, next to the plugin's skills for building with the Elastic stack.